`agent.model` is the object that describes the agent's model in the example response of Get Session Thread (Amazon Bedrock), a beta Managed Agents endpoint of the Claude API. It contains four fields: `id`, `effort`, `inference_geo` and `speed`. The example sets `id` to `"us.anthropic.claude-sonnet-5-5"`, `effort` to an object of type `"low"`, and `speed` to `"standard"`.

```json
"model": {
  "id": "us.anthropic.claude-sonnet-5-5",
  "effort": {
    "type": "low"
  },
  "inference_geo": "inference_geo",
  "speed": "standard"
}
```